**How to switch a member's Claude access off and back on (Enterprise plans)**

To stop a member from using Claude for a while on an Enterprise plan with the single Enterprise seat, find that person in the list at Organization settings > Members and open the dropdown shown under **Tier**. Picking "No seat assigned" unassigns their seat. When the member should have Claude again, return to that page, open the dropdown once more and pick "Enterprise seat."